No reply from Claude in Slack channels is the expected result when the purchase step was skipped during setup and the organization's usage balance is still unfunded. Funding it from the Usage page removes that cause. The balance matters because every channel message and tool action from Claude Tag, available on Team and Enterprise plans, is drawn from it. Claude Tag's setup calls this funding usage credits.